**Why is Claude Code prompting me for a Bash command in `bypassPermissions` mode? It only touches files inside my project.**

Check whether `permissions.blockReadsOutsideWorkingDirectories` is on (it exists from Claude Code v2.1.257). While that block is active, any Bash command the shell parser can't trace raises a permission prompt, and `bypassPermissions` doesn't suppress it. Typical cases are a command that changes directory more than once or one that launches a subshell. It makes no difference that every path named is inside your working directories, since the trigger is that the command can't be traced. The exception is sandboxing: when the command runs in the sandbox and the sandbox is enforcing the block, this prompt doesn't appear.